Two companies are suing each other, and one of them demands shipping records from a freight broker that has no part in the lawsuit. The broker's counsel wonders which grounds for pushing back usually apply.

In the litigation-legal plugin from Anthropic's claude-for-legal repository, the subpoena-triage skill calls this a civil third-party document subpoena: the company is not a party to the litigation, but someone wants its documents. The skill names four usual objection categories for this type: relevance, burden, privilege, and place of compliance or geographic reach.

Counsel can run `/subpoena-triage` with the path to the document. The four categories are starting points, and the skill has Claude confirm the specifics against the forum's rule, which it researches first. That rule is FRCP 45 for federal matters and the state equivalent otherwise.